**Annotated timeline: a video export that hits its time limit**

A client for Claude Managed Agents (beta) uses async tools and answers a custom tool named `export_video`. A custom tool is one that the client's own code runs and answers. The team chose a 15-minute limit, because the client sets its own time limit for each call that its code answers.

**00:00.** A subagent's script calls `export_video`, and the client starts rendering. Another script is generating captions.

**06:00.** Rendering reaches 40%. The tool can't stream this figure, since a call has exactly one result. The client sends a message with the update. The primary thread reads it, even though a subagent made the call.

**15:00.** The limit arrives. The client first stops the render in its own code.

**15:01.** Only then does it send a `user.custom_tool_result` event with `is_error` set to `true`. The field is `isError` in Java and PHP and `IsError` in C# and Go. The text reads: "Export stopped at the time limit. No file was published." It states both that the call was stopped and that the outcome is known. Had the client been unsure, the text would say so.

**15:02.** The script that called `export_video` receives the error. The captions script carries on.

**15:30.** The agent calls `export_video` again. This can happen after a call is ended, so the team made the tool safe to repeat.

A user's request to cancel would follow the same two steps. One case differs: a call that is still waiting for the client's confirmation gets denied, with no result sent.